**What happens after 200 WebSearch calls in Claude Code**

After 200 WebSearch calls, the default limit, each additional call in Claude Code comes back with a notice. It instructs Claude to carry on with what it has found so far and to mention that in its answer. For work that needs more searching, raise `CLAUDE_CODE_MAX_WEB_SEARCHES_PER_SESSION`, supported from v2.1.212. Any positive whole number works, however large. Disabling the limit isn't possible, because a value such as `0` is ignored and 200 stays in effect.

```json
{
  "env": {
    "CLAUDE_CODE_MAX_WEB_SEARCHES_PER_SESSION": "1000"
  }
}
```